# Mentoring dialogue: giving a Claude Managed Agents agent access to a docs site

*The agent runs in a cloud environment with `limited` networking, under the rules introduced on October 7, 2026.*

**Junior:** My session update added `docs.example.com` to `allowed_domains` on the enabled `web_fetch` tool, and I got a 400. The environment's `allowed_hosts` is `["example.com"]`.

**Senior:** An `allowed_hosts` entry matches a single exact host unless it starts with `*.`, so the subdomain falls outside that list. Creating a session with that mismatch would fail the same way. Either put the host in `allowed_hosts` or take the entry out of `allowed_domains`.

**Junior:** We have `allow_package_managers` and `allow_mcp_servers` on. Do those help?

**Senior:** They add no hosts for `web_search` or `web_fetch`. The host has to go in `allowed_hosts`, and doing that opens it to the sandbox as well.

**Junior:** I added it. The agent read the link from a file with `read`, and `web_fetch` returned `url_not_in_prior_context`.

**Senior:** That is a separate rule from the same date, meant to reduce the risk of data exfiltration. `web_fetch` accepts only URLs that already appeared in the session, for example in user message text, a `web_search` result, or a page it fetched earlier. Output from `read`, `bash`, or an MCP tool does not count.

**Junior:** What about the system prompt, or an attached document?

**Senior:** A URL found only in those places is refused too, and so is one that appears only in Claude's own output. Send the URL in the text of a `user.message` event.